A choir director wants an app where singers sign in and find rehearsal schedules. Her nephew warns her that an app usually means arranging several services: somewhere to store data, something to handle logins and a server to run it all. She asks whether that work can be skipped.

According to Bubble's listing in the Claude marketplace, it can. An app built from Claude with the Bubble MCP, a beta connection between Claude and the Bubble app builder, runs on Bubble itself. For that reason there is no separate database, login system or host to set up. The listing says that user accounts, privacy rules that control who sees what, hosting and security come included. The director describes her screens and logic to Claude, and those underlying pieces are supplied by Bubble.